After switching a Claude Managed Agents agent's built-in tools to the `auto` permission policy, it can be tempting to do the same for its MCP tools. The consequence is different there: requests reach an outside service without a person having looked at them. Unless the user has asked for fewer approvals, the better course is to change nothing and let each call pause for confirmation. Leaving an `mcp_toolset` alone does exactly that, since its default policy is `always_ask`.